**Confirming the right Tres Finance organization**

To make sure it is connected and working on the intended organization, Claude first runs a `viewer` query against the tres-finance MCP server, which returns the org's names and cost basis settings:

```graphql
query { viewer { orgName displayName organizationSettings { calculateCostBasisByInternalAccount costBasisStrategy } } }
```

A missing connection or a mismatched org means asking the user to reconnect. Users pass no command-line argument for the org, since `get_viewer` supplies its name. These instructions open Step 1 of the `tres-erp-rule-suggestions` skill in the TRES Finance plugin for Claude Code.